**The `Anthropic` class in the Anthropic SDK for Python**

`Anthropic` is the client class of the Anthropic SDK for Python. It is imported from the `anthropic` package, and instantiating it produces the client object through which an application makes requests to the Claude API.

```python
import os
from anthropic import Anthropic

client = Anthropic(
    api_key=os.environ.get("ANTHROPIC_API_KEY"),
)
```

Here the `api_key` argument receives the value of the `ANTHROPIC_API_KEY` environment variable. That is also the default, so the argument can be omitted.